**Q: I saw MuleSoft come up while browsing Claude's marketplace. Is that something I can actually add to Claude, and what is it meant for?**

Yes. MuleSoft is listed in the Claude marketplace as a plugin, and its page has an "Add to Claude" link. Its tagline is "Govern, manage, and observe your entire Agent ecosystem." The listing describes a MuleSoft MCP (Model Context Protocol) server, which it says helps you scan, discover, govern and manage your API, agent, MCP and LLM ecosystem. The page also names four key features (Scan, Discover, Govern and Monitor) and gives the names of the server's tools.